**Am I right that an agent starts from a blank slate, reasoning-wise, each time the user sends a new message?**

Not necessarily. A Claude agent's reasoning can outlast the turn that produced it. The small inventory agent in Anthropic's example "Build an agent that thinks across tool calls" retains its reasoning from one turn to the next.

On the Claude API, that reasoning travels in thinking blocks, which your application stores and sends back. Returning them is required during a tool loop and recommended in other turns, because the models that keep earlier blocks use that reasoning. If you switch to another model or platform, send the blocks unchanged. The API drops any block that the model can't read and doesn't bill it.